**A cache miss on turn twenty**

An agent built on the Claude Messages API runs for nineteen turns with prompt caching. On the twentieth, it starts its first slow async tool call, and the code extends `tools` to support waiting. The cache is invalidated at that point because `tools` has changed. The entry that was added late is the wait tool, and declaring it on the first request would have avoided the loss.